**`dontAsk` means "don't ask, just do it", right? I want my Claude Code subagent to approve everything by itself.**

It means nearly the reverse. A subagent running with `permissionMode: dontAsk` automatically denies the calls that would otherwise show you a permission prompt. You see no prompt because the call is refused.

Two things soften this. Most calls you have already allowed still go through, and a mod you installed is able to approve some of the calls that would be denied.

The mode that skips prompts is `bypassPermissions`, and a subagent runs in it only when the main conversation does. Also note that your `dontAsk` setting is ignored when the main conversation is in `bypassPermissions`, `acceptEdits` or auto mode.